"Do we start from an empty history now?" asks the developer of a library-catalog chatbot. An admin switched off event recording in Claude Console a month ago, the team wants it back, and the developer is deciding whether the year-in-review report must be rebuilt without the spring data.

The spring data is safe. Turning the Compliance API off doesn't delete events that were already recorded, so they remain part of the Activity Feed, the record of who did what and when. Recording resumes when the Compliance API is turned back on.

What the report loses is the month in between, because activity that wasn't recorded while the Compliance API was off can't be recovered later. The developer keeps the earlier events, gets the **Compliance API** toggle turned back on, and labels the off period in the report.